Over SSH, a Claude Desktop Code session lets Claude read, but not write or edit, the install folders of plugins that the app copies to the host, even if `allowedWorkspaceFolders` doesn't list them. Locally, the Read, Grep, and Glob tools can reach the folders of marketplace plugins that users installed, plugins enabled by the device's Claude Code managed settings (subject to a minimum app version), and plugins and skills delivered by Claude Desktop itself. That local list holds when `disableSideloadFlags` is left unset or set to `false`.